**Q: Our LLM gateway's upstream rejects `output_config.format`. I figured my only option in Claude Code was `CLAUDE_CODE_DISABLE_EXPERIMENTAL_BETAS`, but I want to keep the other pre-release features.**

A narrower variable exists from Claude Code v2.1.288 onward. Set `CLAUDE_CODE_DISABLE_STRUCTURED_OUTPUTS` to `1`, and Claude Code stops sending two things: the structured-output `output_config.format` field and the `anthropic-beta` value that pairs with it.

```bash
export CLAUDE_CODE_DISABLE_STRUCTURED_OUTPUTS=1
claude
```

It is intended for an LLM gateway whose upstream rejects that field and value. The other pre-release capabilities, which `CLAUDE_CODE_DISABLE_EXPERIMENTAL_BETAS` would turn off, stay on.